**Someone flips the auto-approve switch in my agent's UI mid-run. Should I fake a user message to let Claude know?**

Report it with a mid-conversation system message. A state change that your application observes is an operator-level fact, and the `system` role marks it as coming from you and not from the end user. In the Messages API, on a supported model such as `claude-opus-5-6`, append it to `messages`:

```json
{"role": "system", "content": "The user has turned auto-approve off."}
```

The same approach covers other events that your code detects: files that changed on disk, a different set of available tools, or a remaining token budget that fell below a threshold. Because the message lands at the end of the history, the cached prefix still matches.